**Q: What happened to `/output-style` in Claude Code, and how am I supposed to pick an output style instead?**

Claude Code 2.1.73 deprecated the `/output-style` command and directed users to `/config` in its place, so `/config` is where to go for the output style. A change in behavior came along with the deprecation: the output style became fixed at session start. The changelog gives better prompt caching as the reason for fixing it at that point. In practice, under the 2.1.73 behavior, a session keeps the output style it started with.